The `id` of a buffered `agent.message` in Claude Managed Agents (beta) is known before the message arrives when event deltas are on, because the live preview uses the same value:

```text
event_start     {"event": {"type": "agent.message", "id": "sevt_01abc..."}}
event_delta     {"event_id": "sevt_01abc...", "delta": {...}}
agent.message   {"id": "sevt_01abc...", "content": [...]}
```

It appears as `event.id` on the start, as `event_id` on every delta, and as `id` on the buffered event, which is the final thing that the connection delivers for it.